For a quarterly usage dashboard, a data analyst named Tomasz wants to split Claude projects into two groups according to the sort of conversations they contain. His draft guesses the group from the first letters of each project's ID.

The Claude Compliance API states the answer directly. Calling `GET /v1/compliance/apps/projects/{project_id}` ("Get project details") returns a boolean named `is_coordinated`. When it is true, the project's conversations are remote sessions. When it is false, they are chats. Tomasz should branch on this field, since project IDs are opaque.

The flag also changes how he reads neighboring fields. With `is_coordinated` true, `chats_count` counts remote sessions (up to 5,000), `is_private` is always true, `deleted_at` is always null, and `updated_at` moves only when the project's own record changes.